**Found a typo in the description of a tool Claude hasn't used yet, forty turns into a session. Fix it now or wait for a new conversation?**

That depends on whether the tool is deferred and whether anything has referred to it. In the Claude API, a tool declared with `defer_loading: true` stays out of Claude's context, and out of the prefix check, until a message or a tool search result refers to it. The prefix check is the test, on models with preserved thinking, that earlier content is unchanged.

If nothing has referred to the deferred tool, go ahead: adding, updating, or removing it isn't a change. After the first reference, the same edit is a change to `tools`, which can invalidate later thinking and get a 400 error.